Arjun maintains a dozen open source packages and has a Claude Code script that fans out many helpers to audit dependencies. He wants it in every package, but one repository needs its own variant.

The script is a dynamic workflow, a `.js` file the runtime executes to spawn and coordinate many subagents. Workflows saved in `~/.claude/workflows/` are available across all his projects on this machine. They load at startup when workflows are on, and each runs as a `/<name>` command, so a workflow named `audit` runs as `/audit`.

For the odd repository, Arjun saves a workflow with the same name in that project's `.claude/workflows/`. The project workflow takes precedence there, while the home-directory version serves the other packages. If the command doesn't appear, he should check that workflows are on.